**A check before a person sees the work**

"A check before a person sees the work" is a readiness item for human-agent teams in Claude Academy's course "Building Effective Human-Agent Teams." It means that an AI agent's key work is reviewed before it reaches a human teammate. The review can take one of three forms: a rubric, a test, or a second agent. Having such a check cuts the time it takes to finalize the agent's work.